**Is there a Claude plugin that covers social media stats, and which networks does it handle?**

Yes. Socialinsider is a plugin listed in the Claude marketplace, and its purpose is social media analytics. The listing names six networks: Instagram, Facebook, TikTok, YouTube, LinkedIn and X. The plugin works from a Socialinsider account, pulling live engagement, reach and follower data from it so that Claude can work with those numbers. A team that posts short video on TikTok and YouTube and company updates on LinkedIn, for example, would find all three of those networks among the six that the Socialinsider plugin lists.